Running `ant beta:sessions connect` in a terminal brings up an interactive viewer for a Claude Platform session. The command is part of the Anthropic CLI (`ant`) and carries the `beta:` prefix in its name. The viewer has keybindings, and it shows a prompt in which the user chooses to allow a tool call or deny it.